A host page needs a way to tell its Zoom iframe to join a meeting, and the iframe needs a way to report back. Going inward, the parent calls `iframe.contentWindow.postMessage` with a `JOIN_MEETING` message holding a meeting number and password, addressed to `'https://your-app.com'`. Going outward, the iframe calls `window.parent.postMessage` with a `MEETING_STATUS` message addressed to `'*'`. Both directions are the `postMessage` examples in the Zoom plugin's Web SDK Embedding guide for Claude.